**Q: When S&P Global's earnings preview compares a company with its peers, how do the charts make the company I'm researching stand out?**

Both peer charts in the earnings-preview-beta report template (S&P Global plugin, anthropics/financial-services repository) read an `isSubject` flag. `createCompPerfChart` rebases each ticker's prices to 100 by dividing by its first value, then draws the subject company (`isSubject: true`) as a solid line of width 3 and competitors as dashed lines of width 1.5. `createPEChart` sorts companies by LTM P/E from highest to lowest into a horizontal bar chart (`indexAxis: 'y'`), coloring the subject navy and peers light blue. A call using two rows of the template's sample data:

```js
createPEChart('chart-pe-comp', [
  { label: 'COST', pe: 52.3, isSubject: false },
  { label: 'WMT', pe: 28.1, isSubject: true }
]);
```